**Q: How do I set up the Zoom Video SDK client in a Next.js App Router component, and how do I clean it up afterwards?**

Both steps go in one `useEffect`. The App Router client component in the Zoom plugin (a partner-built Claude plugin in Anthropic's knowledge-work-plugins repository) imports `ZoomVideo` from `@zoom/videosdk`, creates the client with `ZoomVideo.createClient()`, and awaits `init` with the arguments `'en-US'`, `'Global'` and `{ patchJsMedia: true }`. The effect's cleanup function calls `ZoomVideo.destroyClient()`.

```tsx
useEffect(() => {
  const init = async () => {
    const zmClient = ZoomVideo.createClient();
    await zmClient.init('en-US', 'Global', { patchJsMedia: true });
    setClient(zmClient);
  };
  init();

  return () => {
    ZoomVideo.destroyClient();
  };
}, []);
```

`setClient` stores the initialized client in component state. The file, `app/video/page.tsx`, starts with the `'use client'` directive.